Longer answers reliably win with a model-based grader unless its prompt says otherwise. In an eval of a Claude API application, a padded response can therefore beat a short one that is equally correct. The countermeasure is an explicit instruction to the grader that length earns nothing for its own sake. The preference being corrected is called verbosity bias.